Owner access, a beta setting for custom roles in Claude Enterprise announced on October 20, 2026, removed an either-or choice that admins used to face. Owners skip custom roles. Before the setting existed, an admin could give someone an Owner's admin permissions or govern that person's models, connectors, and features, but could not do both. With Owner access on a custom role, the two can be combined.